**Q: First time flashing a Cardputer with m5-onboard. The log showed `Lost connection, retrying`, and later something about `watchdog-reset` failed. Did the flash go wrong?**

Neither message necessarily means a bad flash. According to the m5-onboard skill in Anthropic's cwc-makers plugin, flashing over native USB can intermittently throw `Lost connection, retrying` in the middle of the erase, and esptool recovers from it.

The `watchdog-reset` step is a teardown that runs after flashing, and it can fail even when the flash itself succeeded. The skill's `flash.py` parses esptool's stdout and treats that specific failure pattern as non-fatal when `Hash of data verified` appeared. From there, `onboard.py` falls back to `flash.native_reset()` and then, if needed, coaches you through a manual RESET.